The canvas in Claude Design holds artboards, and each artboard holds layers such as text, shapes and images. Placing a new text layer, artboard, shape or note on this canvas needs a mouse or trackpad, which is a known limitation for keyboard use. Someone working with only a keyboard can ask Claude in the conversation to add the item instead. Existing artboards and layers can still be moved, duplicated and deleted with keys.